# Claude for Small Business: what the plugin does

The information a small business owner needs is usually spread over several systems, including the books, the payment processor, the CRM (the tool that tracks customers and deals) and the inbox. The Claude for Small Business plugin is built for that situation. Once it is installed and set up in Claude, a short prompt can run a workflow of several steps that draws on those tools together.

The plugin works through skills, each of which gives Claude instructions for a job. They include `/monday-brief` for a weekly overview, `/close-month` for month-end reconciliation, `/plan-payroll` for a cash forecast ahead of payday, and `/invoice-chase`. These workflows can be run in Cowork. Someone who doesn't see Cowork can open a new conversation in Claude and follow the same steps there.

**Access.** Connecting a tool does not widen what the user can see. Claude reads what the user's own account in each tool can read, and data that the account cannot reach stays out of Claude's view too.

**Responsibility.** Claude prepares the work and shows what it found. The significant calls, such as what to charge, what to sign and what to send the accountant, belong to the owner and the professionals who advise the business.

**Data use.** The way Anthropic uses a person's data depends on their plan. Individual plans have one policy, and Team and Enterprise plans have another, so an owner should read the one that matches the plan they are on.